**A federation rule belongs to one environment**

A federation rule for AWS workloads in Claude API Workload Identity Federation should cover a single environment. Production, staging and development each get a distinct rule, and each rule's `match` block is locked to the narrowest scope that fits its workload. Widening one `subject_prefix`, the field that matches the token's subject, until it covers all three environments is the approach to avoid.